An IT administrator has set up a standard Claude Code toolset for her company. Then she finds developers launching it with extra command-line options that load their own add-ons for a run, and support tickets become hard to reproduce. Loading things this way is called sideloading, and the setting `disableSideloadFlags` stops it: Claude Code rejects the CLI flags that sideload plugins, subagents, and MCP servers.

This key can go only in managed settings, the ones an organization deploys, so she adds it there and not to anyone's `~/.claude/settings.json` or a project file. If an app such as Xcode still needs to pass an MCP server to Claude Code while `disableSideloadFlags` is on, a second managed-only key, `allowedMcpConfigFlagServers`, lets it do so.